**Decision Guide: Which Dictation Data Description Applies to Your Account?**

Dictation is the feature of the Claude mobile apps that converts spoken prompts into text. Anthropic's Privacy Center explains what personal data dictation collects, and it does so in separate descriptions for two groups of products. Identify the group first, then read the matching description.

**Step 1: Identify the product group.**

- *Commercial products* include, for example, Claude for Work and the Anthropic API.
- *Consumer products* include, for example, Claude Free, Claude Pro and Claude Max, along with Claude Code when it is used with one of those accounts.

**Step 2: If the product is a consumer product,** consult the Privacy Center's description for consumer products. The statements in Step 3 are made for commercial products.

**Step 3: If the product is a commercial product,** these answers apply to dictation on the Claude mobile apps:

- *Is the recording of my speech kept?* No. Once the speech has been converted to text, Anthropic deletes the audio recording.
- *Is the text deleted along with the audio?* No. The chat's text is kept according to Anthropic's retention periods.
- *Does my voice go into model training?* No. Anthropic does not use your voice for training its models.

Claude Code deserves a careful check in Step 1. A developer who runs Claude Code with a Pro or Max account falls in the consumer group. Broader information about Anthropic's privacy practices is available in Anthropic's Privacy Policy and Privacy Center.